Stacked pull requests, meaning pull requests into a branch other than the default one, are reviewed by the pull request review crew (`pr-review-crew` in anthropics/claude-quickstarts) against the branch they target. The crew therefore sees only that pull request's own change. Its settings do not follow the same path: `crew.toml`, the rules files and the protected paths are always read from the default branch and never from the branch below in the stack.